After a customer uninstalls a Zoom Marketplace app, the stored installation for that account gets cleaned up. The partner-built Zoom plugin's Marketplace Publishing & ISV Guide does this in the webhook handler, taking the account ID from `payload.account_id` and removing the matching row from the installations table:

```javascript
await db.query('DELETE FROM zoom_installations WHERE account_id = $1', [accountId]);
```

An optional follow-up call, `cleanupCustomerData(accountId)`, deletes the customer's remaining data per compliance requirements, and the handler finishes with a 200 response. The webhook event that triggers this cleanup is named `app_deauthorized`.